**When an approved custom tool may begin**

Sending an approval is not yet the moment to execute a client-side custom tool. A Python client for Claude Managed Agents with async tools enabled (calls run while the agent continues) first parks the call in a dictionary, for example `asked[event.id] = event`, when its `evaluated_permission` is `"ask"`. Three things must then hold: the server has repeated the confirmation with the same ID in `tool_use_id`, the repeated `result` reads `"allow"`, and no result exists for that call so far. The repeated event to watch for has the type `user.tool_confirmation`.